**Q: I'm a Core Maintainer hopeful, and I assumed that anyone on the MCP steering side could put forward a change to how the project is governed. Is that right?**

No. In the Model Context Protocol (MCP) project, only Lead Maintainers can propose amendments to the governance structure. Lead Maintainers are the project's final decision makers. Core Maintainers, who drive overall project direction, have a different part to play: they vote. An amendment takes effect when two-thirds of all Core Maintainers approve it, so the threshold is measured against the entire Core Maintainer group.

There is one more step beyond that vote. MCP is established as "Model Context Protocol a Series of LF Projects, LLC", and an approved amendment also needs the approval of LF Projects, LLC.